Checking whether an ongoing chat in Claude Mobile is using memory takes one tap on "+" beside the message box: the switch shown there reflects the chat's setting, though it's locked once a first message has been sent. In some versions it sits under "More". Because of that lock, anyone who wants a phone conversation without memory has to decide up front. With the latest app version installed, open a new chat, switch "Memory" off in that sheet (behind "More" if it isn't visible), close the sheet, and send the opening message.